An extraction script that asked OpenAI for generic JSON stops with a 400 error when it is redirected to Claude through the OpenAI SDK compatibility layer. The cause is a `response_format` of `json_object`, and switching to `text` produces that error too. To get JSON through this field, the developer has to write out a schema, respect the JSON Schema limitations that apply to Claude's structured outputs, and send it as `json_schema` with `strict: true`, the single form that the layer accepts.